# Design note: isolating session memory with systemd or containers

**Goal.** In our Claude Code self-hosted environment (public beta, Team and Enterprise plans), each runner, the process that executes cloud sessions on our hosts, should have a memory limit that covers exactly one session at `--capacity 1`.

**Option A: systemd with no container.** We set `MemoryMax` on the runner's unit. This restricts us to one runner per host. Runners that use the same `--base-dir` on one filesystem share the repositories cloned there. At `--capacity 1` with no `checkout` hook, for example, their sessions on one repository can work in the same checkout at the same moment.

**Option B: one container per runner.** This is the way to place several runners on one host. The memory setting depends on the platform:

- Kubernetes: `limits.memory`
- Docker: `--memory`
- Compose file: `mem_limit`

Two rules come with it. First, every container uses the same `--base-dir` path, backed by storage that no other runner's container mounts, so each runner has its own working directory. Second, the containers' limits must add up to less than the host's memory, because a host that runs out lets the kernel kill processes anywhere on it.

**Rejected: several sessions under one limit, separated by other means.** On Kubernetes, the kubelet's `singleProcessOOMKill` setting does not separate sessions at either value. A memory `ulimit` in the wrapper script fails too: the kernel enforces a value such as `ulimit -v` on each process individually, so it puts no cap on a session's total.

**Decision.** Hosts that run a single runner may use Option A. Any host with more than one runner uses Option B.